**Q: I'm just getting started with Claude Managed Agents. How do I set up the place my agent runs, and do I need a new one every time?**

You create an environment, and one can serve many runs: in the Claude Managed Agents API an environment is reusable. Unlike an agent, it is not versioned. Send `POST /v1/environments` with a name and a config. This body asks for a cloud environment with unrestricted networking and pandas installed through pip:

```json
{"name": "<name>-env",
 "config": {"type": "cloud", "networking": {"type": "unrestricted"},
            "packages": {"pip": ["pandas"], "npm": []}}}
```

The `ant` CLI, installed with `brew install anthropics/tap/ant`, is an equivalent route:

```bash
ant beta:environments create --name "<name>-env" --config '{type: cloud, networking: {type: unrestricted}}'
```

Raw HTTP calls carry the header `anthropic-beta: managed-agents-2026-04-01`.